**Two sites, two starting versions, one target**

An orchard cooperative runs a harvest-planning assistant at two packing sites. One installation of self-hosted Claude Managed Agents is on 0.17.0 and the other is on 0.16.0. The engineer wants both on 0.20.0 and wonders whether one checklist covers them.

Each site needs its own list, because the required changes are grouped by starting release, and an operator works down only as far as the installed one:

- The 0.17.0 site applies the "From 0.18.0" and "From 0.17.0" changes. The "From 0.16.0" changes don't apply to it.
- The 0.16.0 site applies those two groups plus the "From 0.16.0" changes.

After the last applicable group, the operator moves on to stopping running work. The installed release number appears in the name of the archive used for the install, and the releases in between don't need to be installed.